A pub-quiz company wants to trial its question-writing agent on the newer Claude generation. The developer needs to know which candidates she can put in the test spreadsheet without guessing at names.

Her agent runs on Claude Managed Agents (beta), which supports thirteen Claude 5-series models across five families:

| Family | Supported IDs |
| --- | --- |
| Fable | `claude-fable-5`, `claude-fable-5-1`, `claude-fable-5-2` |
| Mythos | `claude-mythos-5`, `claude-mythos-5-1`, `claude-mythos-5-2` |
| Opus | `claude-opus-5`, `claude-opus-5-5`, `claude-opus-5-6` |
| Sonnet | `claude-sonnet-5`, `claude-sonnet-5-5`, `claude-sonnet-5-6` |
| Haiku | `claude-haiku-5-5` |

It supports `claude-mythos-preview` too, an ID with no version number. The numbering differs by family, so she cannot fill the rows by pattern. Fable and Mythos continue with `-5-1` and `-5-2`, Opus and Sonnet continue with `-5-5` and `-5-6`, and Haiku has just one 5-series entry.